The `oc-status/` folder of Anthropic's litigation-legal plugin collects a dated subfolder from runs of `/litigation-legal:oc-status`, the command that drafts status requests to outside counsel (OC), and old ones accumulate. According to the folder's `_README.md`, nothing needs them after OC has responded and the matter history is updated. Its housekeeping advice reads: "Feel free to delete older than 30 days."